**Reading SSH and cloud logins from the Claude Desktop Code tab**

Saved SSH and cloud logins became readable again to sandboxed commands in the Code tab of Claude Desktop, under one condition. The change, aimed at Claude Desktop admins, shipped in Claude Code 2.1.345 on December 10, 2026. It held only where a single setting was responsible for turning the sandbox on, and that setting was `allowedWorkspaceFolders`.